A manufacturer's engineering group wants an agent that runs simulation software installed on its own machines. One architect assumes this means hosting everything, while another thinks only the commands need to run in-house.

Claude Managed Agents has two options with similar names. With self-hosted sandboxes, the sandboxes sit on your infrastructure and run the agent's tool calls there, while Claude still runs on Anthropic's side. With Self-hosted Claude Managed Agents, the whole service moves to your infrastructure: you host the API, the agent loop, the storage and the sandboxes.

The deciding question is how much of the service the group wants to operate. Reaching locally installed simulation software is a matter of where tool calls execute, so self-hosted sandboxes match that goal. The full self-hosted service fits if the group also intends to run the API, loop and storage itself.